Two saved folders of request bodies are all that the maintainer of a meal-planning chatbot on Claude Sonnet 5.5 has, and she wants to examine them without installing packages. Her bot sometimes loses its earlier reasoning, which points to preserved thinking: the Claude API check that each replayed `thinking` block still matches the system prompt, tools and messages that came before it.

The preserved-thinking migration workflow (`/claude-api preserved-thinking-migration`) ships two Python 3 scripts with no dependencies, `prefix_diff.py` and `drop_block_probe.py`, under `shared/preserved-thinking-migration/`. Credentials are needed only for the probe's live modes, and neither script prints them.

That path is relative to the skill's base directory, so she prefixes it with that directory. She launches the scripts from her own project directory, because relative paths to her captured requests resolve from there.